A developer who wants Claude to use third-party tools from a remote Model Context Protocol (MCP) server, such as one from Zapier or Asana, can put that server's URL in an Anthropic API request. No client code has to be written, and Anthropic says any remote MCP server can be connected this way. The feature that makes this work is the MCP connector, which Anthropic announced on May 22, 2025.